**Q: I inherited an older Zoom Phone integration, and its routing field names don't seem to match what I'm reading in the docs. I suspect that mismatch is a known thing. Is it?**

Your suspicion is correct. The Zoom Plugin, a partner-built Claude plugin for Zoom integrations, flags this in `call-handling-patterns.md`, a reference file in its phone skill. Under the heading "Drift watchpoints", it warns that routing field names in the Zoom Phone call handling API differ between parts of the docs and old implementations. It gives a second warning as well: "Enum/action values may evolve." The enumerated values and action values that your inherited code relies on may therefore change over time, in addition to the naming differences that already exist.